**Faster output for a Terraform-managed agent**

Significantly faster output token generation, at premium pricing, is what the Anthropic Terraform provider documents for the `"fast"` mode of a Claude Managed Agents agent. The other mode, `"standard"`, is the default. Some models do not support `"fast"`, and pairing it with one of them is rejected when the agent is created. Deleting the setting from the configuration does not reset it: the current mode stays until the model `id` changes. The setting is `speed`, in the `model` block of `anthropic_beta_agent`.